Among Anthropic's customer case studies, the industry category "Beneficial Deployments" includes a small North American company that removes carbon from the atmosphere and uses the Claude Platform in that work. The case study describes uses of Claude that run from accelerating scientific research to automating verification processes. The company it profiles is Charm Industrial.